**Recognizing a `service_account_workspace_member` entry**

A JSON object whose `type` is `"service_account_workspace_member"` appears in the example 200 response for listing a workspace's service accounts with the Claude API. Alongside `type`, it carries `workspace_id`, `workspace_role`, `service_account_id`, `implicit` and `created_by_actor_id`. Such an object is a `ServiceAccountWorkspaceMember`, found in the `data` array of List Service Account Workspace Members (`GET /v1/organizations/workspaces/{workspace_id}/service_accounts`).